A QA engineer wants to move from a rejected key to her subscription in one pass. Claude Code (v2.1.169 or later) is showing "Your organization has disabled API key authentication", and the hint names where the key lives.

If the hint names `ANTHROPIC_API_KEY`, she unsets it in the current shell, removes it from her shell profile or `.env` file, and relaunches. On macOS or Linux:

```bash
unset ANTHROPIC_API_KEY
claude
```

If the hint names `apiKeyHelper`, the setting for a script that supplies a key, she deletes that setting from `settings.json`.

With the key source gone, she runs `/login` to sign in with her claude.ai account. Finally, `/status` lets her confirm that the active credential is her subscription rather than an API key. Removing the source comes first because environment variables and `apiKeyHelper` take precedence over `/login`.